**Welcome letter to a new C# engineer**

Hello Tomás,

Before your first ticket, here is some background on a tool you will see every day. Our services call Claude, and when you ask Claude for help with that code, it draws on `claude-api`. This is an Agent Skill that supplies Claude with current API reference material, SDK documentation, and best practices.

You have nothing to install on your laptop, because Claude Code ships with the skill. It is open source and does not depend on Claude Code, though. Any environment that supports Agent Skills can get it from https://github.com/anthropics/skills:

```bash
npx skills add https://github.com/anthropics/skills --skill claude-api
```

C# is one of eight languages that the skill handles. The other seven are Python, TypeScript, Go, Java, PHP, Ruby, and cURL. That list is identical for the Messages API and for Claude Managed Agents (beta), so our C# code is covered on both surfaces.

You may wonder whether eight languages' worth of material crowds out your own code in the context. It does not, because the skill uses progressive disclosure, meaning that Claude reads only the relevant parts. What counts as relevant depends on the language of the project, on the surface, and on the task. If you are adding streaming to a C# service on the Messages API, Claude loads that documentation and leaves the Ruby batch material unread.

The skill starts in one of two ways. Often it activates automatically, prompted by your code or by what you ask. You can also call it yourself in any environment where it is installed: type `/claude-api` alone, follow it with a subcommand, or follow it with prose:

```text
/claude-api add streaming to this C# chat endpoint
```

See you Monday,
Ingrid